"A field guide to Claude Fable 5: Finding your unknowns" is an article published on claude.com on July 6, 2026, filed under the Claude Code product. It presented work with Claude Fable 5 as an iterative process in which the user keeps discovering their unknowns before, during and after implementation. By "unknowns" the author means the difference between what the user gives Claude (prompts, skills and context) and the place where the work needs to happen, such as the codebase and its actual constraints.